Correlating an automatically ended Security posture attestation with its cause requires allowing for delay. The Activity Feed of Anthropic's Compliance API stamps an automatic change, for example a `lapsed` activity, with the moment of recording, which can fall after the underlying change. Changes that a person makes are stamped with the time at which they happened. In both cases the timestamp is the `created_at` field of the `org_security_control_attestation_updated` activity.